Consider Eva, the assistant for Acme Insurance Company in Anthropic's example Claude support chatbot. A company deploying such an assistant wants her replies to stay focused on its own brand, with no reference to what rival insurers sell or offer. A competitor mention filter handles that need. The company also wants Eva to keep the same persona and style when a conversation grows long and complex, which is the goal of the guardrail called increasing output consistency.